**Whom to ask when a Claude Enterprise organization has a parent**

A team in a Claude Enterprise organization that is linked to a parent organization should take its request for compliance access to the parent organization's Primary Owner. One change by that person takes effect across all of the linked organizations. The setting in question is the one that enables the Claude Compliance API, the basis for integrations with security and compliance platforms.